**Q: Experienced legal ops person here. My understanding is that the tabular-review skill treats text from the other side's documents as untrusted when writing spreadsheet cells. Do I have that right?**

You do. The tabular-review skill in the corporate-legal plugin of Anthropic's claude-for-legal repository treats counterparty-sourced text as attacker-controlled, naming contract quotes, party names, registered agent data and CLM (contract lifecycle management) exports. Before writing any cell in Excel, Sheets or CSV output, Claude must neutralize formula injection by prefixing a single quote:

```
'=SUM(A1:A10)
```

That cell displays `=SUM(A1:A10)` as text instead of executing it. The rule covers every cell containing text from a document, a tool result or a user paste. Column headers that Claude controls and values that it computes are considered safe.